**Q: People keep saying "agent loop." What is it, and do I really have to write one myself?**

The agent loop is the cycle in which Claude acts, observes and decides. You can write that loop by hand, or you can collapse the hand-written version with the Tool Runner in the Claude SDK. Writing it yourself is therefore optional, but it is a useful exercise. The Claude Academy course Claude Platform 101 has learners build the loop by hand first and brings in the Tool Runner afterward, so that they understand what the Tool Runner does for them.